**When Claude Code's first attempt is wrong**

A missed first try is no reason to begin again. Say you asked Claude to "Fix the login bug" and its change addressed the wrong area. Send a follow-up in the same conversation that points to the right place, for instance "The issue is in the session handling." Claude then changes its approach. This pattern of stating a goal and refining it through corrections is what it means for Claude Code to be conversational.